**Async tools and the scripts behind them**

Async tools are part of the Claude Managed Agents beta, which uses the beta header `managed-agents-2026-04-01`. With the feature on, the agent writes short scripts and makes its tool calls from them. Open calls therefore don't hold up the rest of its work, and it can answer messages before their results come back. The feature fits agents whose tools are slow. A developer has two jobs: enable it when creating the session, and answer every tool call as that call's event arrives.